**Three readings of an effort sweep**

Flat, steep and mixed are the labels for the curve that a Claude API effort sweep produces when cost and quality are compared across settings:

- Flat: the lower setting handles this workload.
- Steep: the higher setting earns its cost, and the benefit is now a measured number instead of a worry.
- Mixed: certain tasks change outcome between settings, and those tasks should be named.

Each reading applies only to the workload and model that were tested.